The Faraday connector gives Claude three ways to model behavior in a user's account on Faraday, a customer context platform. Claude can train Outcomes, which are propensity models for churn, conversion, LTV (lifetime value) and lead scoring. It can also discover Persona Sets and build Recommenders. The connector's listing in the Claude marketplace groups these abilities under the heading "Model behavior".